Claude may draw on a Cowork project's memory in an ordinary chat outside projects, or draw on what it remembers about the user while inside a project. This happens by default in organizations that deploy Claude Desktop with their own model provider, for old and new projects alike. In both directions Claude only reads and cannot alter the memory it borrows. To keep one project's memory apart, open **Memory** on that project's page and switch off **Use account memory**. Where the organization has enabled the project coordinator, look for the switch in the project's settings, under **Memory**.